Chloe, a data analyst learning Go, is staring at nested JSON from the National Weather Service API. She wants typed values she can format for Claude for Desktop instead of digging through raw maps.

The Model Context Protocol (MCP) weather server in Go decodes these responses into structs that carry only `json` tags; `jsonschema` tags appear on the tool input structs instead. `PointsResponse` holds the `forecast` URL under `properties`. `ForecastResponse` holds a list of `ForecastPeriod` entries with `name`, `temperature`, `temperatureUnit`, `windSpeed`, `windDirection` and `detailedForecast`. `AlertsResponse` holds `AlertFeature` items, each wrapping `AlertProperties`:

```go
type AlertsResponse struct {
	Features []AlertFeature `json:"features"`
}

type AlertFeature struct {
	Properties AlertProperties `json:"properties"`
}

type AlertProperties struct {
	Event       string `json:"event"`
	AreaDesc    string `json:"areaDesc"`
	Severity    string `json:"severity"`
	Description string `json:"description"`
	Instruction string `json:"instruction"`
}
```

In `ForecastPeriod`, `Temperature` is an `int` and the other five fields are strings.